**Comparison: three tool groups in the Sendcloud plugin for Claude**

According to its Claude marketplace listing, the Sendcloud plugin lets a merchant link a Sendcloud shipping account to Claude and handle orders, labels, tracking, returns, service points and checkout, which the listing calls the whole delivery journey, just by asking. Three of the plugin's tool groups, analytics, brands and contracts, differ in the operations that their tool names show.

| Group | Tool | Operation named |
|---|---|---|
| Analytics | `analytics_analytics_get_carrier_transit_times` | get carrier transit times |
| Analytics | `analytics_analytics_get_shipping_option_transit_times` | get shipping option transit times |
| Brands | `brands_brands_get_all_brands` | get all brands |
| Brands | `brands_brands_get_brand_by_id` | get one brand by ID |
| Contracts | `contracts_scp_get_all_contracts` | list contracts |
| Contracts | `contracts_scp_get_specific_contract` | fetch one contract |
| Contracts | `contracts_scp_get_all_contracts_schemas` | get contract schemas |
| Contracts | `contracts_scp_post_create_contract` | create a contract |
| Contracts | `contracts_scp_patch_contract` | update a contract |
| Contracts | `contracts_scp_delete_contract` | delete a contract |

The four analytics and brand tools in the table are all named as get operations. The six contract tools divide evenly: three are get operations, and three create, update or delete a contract. Brands and contracts share a pattern, since each has one tool that returns the full set and another that returns a single item.

The listing states one rule about what a connected user can reach: "Access follows your existing Sendcloud permissions."